Yuki moved her team's deployment checklist from a project folder onto their MCP server, so that Claude Code gets it from there. The header still says this:

```yaml
---
name: deploy
description: Deploy the application to production
context: fork
---
```

Locally, `context: fork` ran the skill in its own subagent context. From the server, it has no effect.

Because the MCP server supplies the content, Claude Code ignores certain frontmatter fields (the YAML settings at the top of a skill) in an MCP skill. The ignored fields are `allowed-tools`, `disallowed-tools`, `hooks`, `model`, `effort`, `context`, `agent`, `background`, `shell`, `paths`, and `metadata`.

If Yuki needs `context`, she should keep the checklist as a local skill, for example in the project's `.claude/skills/deploy/` directory. Skills from MCP servers require Claude Code v2.1.331 or later.